For onboarding, a language school replays good claude.ai conversations as an animation. Its developer makes each of Claude's answers begin "typing" at the timestamp on the message, and the playback feels wrong: a long silence comes first and the text starts late.

The timestamp means something different for each role. In the `chat_messages` array returned by the Compliance API's Get chat messages endpoint, `created_at` on a message with `"role": "user"` is the moment the user sent it. On a message with `"role": "assistant"`, `created_at` is the moment Claude finished generating it, not the moment it began. The animation should therefore end the typing effect at the assistant's `created_at`, and the preceding user message's `created_at` is a workable place to start it.

This endpoint is limited to Claude Enterprise organizations and requires a Compliance Access Key with `read:compliance_user_data`.